**Q: My run is finished. How do I tidy up the session and environment in Claude Managed Agents from Python?**

Archive both of them. First wait until the session reaches idle status, then archive the session, then archive the environment. Each call passes the `managed-agents-2026-04-01` beta header through `betas`:

```python
import anthropic

client = anthropic.Anthropic()
BETAS = ["managed-agents-2026-04-01"]

# Wait here until the session has reached idle status.

client.beta.sessions.archive(session.id, betas=BETAS)
client.beta.environments.archive(env.id, betas=BETAS)
```

In this code, `session` is the session you ran and `env` is the environment you created for it. They are separate resources with separate archive calls: `client.beta.sessions.archive` takes the session ID, and `client.beta.environments.archive` takes the environment ID. A full cleanup makes both calls.